**Token usage shot up after I added orchestration mode. Bug?**

Probably not; the increase comes with the design. Orchestration mode is a pattern built on the Claude API in which each substantive request is split across parallel subagents by default. That fan-out multiplies token usage, because one user request can spawn many subagent conversations. For a sense of scale, Anthropic's Python example lets the model queue as many as 200 subtasks in one call to its Workflow tool (`MAX_TOTAL_SUBTASKS`), with up to 15 turns per subagent (`MAX_SUBAGENT_TURNS`).

Reserve the mode for work that justifies the cost. Once that work is done, send the exit notice as a mid-conversation system message, and the Workflow tool goes back to per-request opt-in.